The Copilot Money connector for Claude provides four tools for recurring charges held in the Copilot Money personal finance app. The set has one tool named for the recurring items themselves, one for their payments, and two for key metrics, one of them aggregated:

```
get-recurrings
get-recurring-payments
get-recurring-key-metrics
get-recurring-aggregated-key-metrics
```

At present the connector can only view Copilot Money data.